**Does auto-summarizing eat into my rate limit?**

*Q: We run close to our rate limits on the Claude Messages API. If we enable threshold compaction, does the summary step count against them, and how would we see it?*

A: It counts. Writing the summary takes an extra sampling step, and that step contributes to both rate limits and billing. With the `compact-2026-01-12` beta, the response itemizes it in `usage.iterations`, one entry per sampling iteration. A request that compacts shows a `compaction` entry first and then the main `message` entry, each carrying its own token counts:

```json
{
  "iterations": [
    { "type": "compaction", "input_tokens": 180000, "output_tokens": 3500 },
    { "type": "message", "input_tokens": 23000, "output_tokens": 1000 }
  ]
}
```

The first entry is the cost of producing the summary; the second is the reply generated afterward.